A skill in Claude Code is a reusable workflow defined in a file at `.claude/skills/<name>/SKILL.md`, where `<name>` is the skill's directory. Skills are checked into the repository and shared with the team. The Claude Code team at Anthropic gives a rule of thumb for creating one: if you do something more than once a day, turn it into a skill. The legacy `.claude/commands/` path still works, but skills are the recommended approach.